About 2.5M Unicode characters, or some 555k words, is the amount of text that 1M tokens covers on the tokenizer Anthropic introduced with Claude Opus 4.7. Anyone who remembers 750k words per million tokens is recalling the estimate for models that predate that tokenizer, and another rough figure equates 150k words with 200k tokens. The 555k-word estimate is the one that describes the 1M-token context window of Claude Fable 5.